**Briefing: two kinds of checks in the Zoom plugin's Flutter Video SDK upgrade checklist**

The partner-built Zoom plugin in anthropics/knowledge-work-plugins includes a Version Drift page for teams using the Zoom Video SDK through its Flutter wrapper. The page cautions that the documentation, the native SDKs and the Flutter wrapper can each drift independently of the others. Its answer is a five-step upgrade checklist, and the steps can be sorted into checks that inspect names and contents and checks that run the app.

*Inspection steps.* Step one compares the wrapper's version metadata and changelog against the real package content. Step two re-validates API enum names along with helper method signatures. Step four re-checks event constants and error handling mappings. Steps two and four together cover the identifiers and mappings that an app's code depends on: enums, helper methods, events and errors.

*Execution steps.* Step three re-tests the lifecycle. Step five, the last item, re-runs smoke tests, which are quick functional checks, for chat, share, recording and transcription.

*Which steps are conditional.* Only the final step carries a stated condition. The checklist words it as "Re-run smoke tests for chat/share/recording/transcription if used." A team whose app records sessions re-runs the recording smoke test, and a team whose app has no transcription can skip that one. The first four steps are listed without any such condition.

*Order.* The two kinds of checks alternate after the start: inspect the package, inspect the API, run the lifecycle, inspect events and errors, and run the feature smoke tests.